A cost script for the Claude API has to select the right rates before it multiplies anything. If the response shows `"fast"` in `usage.speed`, the request calls for fast mode rates; fast mode runs on Claude Opus 5.5 and Claude Fable 5.2 at double the standard token prices. If the model is Claude Haiku 5.5, measure that request's prompt length with cached reads and cached writes included, then apply the rates for that length under long context pricing.